**Do I open a screenshot in text mode or binary mode to store it with Claude? And where does the content type go? Python beginner.**

Open it in binary mode, `"rb"`. The content type is the last item in a three-part tuple passed as `file` to the Files API's `client.files.upload`: the filename first, then the opened file, then the content type, which is `"image/png"` for a PNG.

```python
import anthropic

client = anthropic.Anthropic()

image_file = client.files.upload(
    file=("photo.png", open("photo.png", "rb"), "image/png"),
)
print(image_file.id)
```

Keep `image_file.id`, because later messages refer to the picture by that ID. Uploading is free, and a file can be up to 500 MB. No beta header is required, but you need SDK 0.124.0 or later. Amazon Bedrock and Google Vertex AI don't have the Files API.